**Two kinds of condition in a Claude Opus 5.6 migration**

A step in moving Messages API code to Claude Opus 5.6 can depend on what the application does, on the model it currently runs, or on both. The tool-related steps show all three cases.

Some steps depend only on the application's design. If the model gives its answer through a tool, the code has to cope with responses that hold no text. If server tools and client tools are both in use, the tool loop needs a check. If the application places a system message after tool results to pass along a decision or a handoff note, that message should gain an introductory line. These three hold for any starting model.

One step depends only on the starting model. Checking how the code reads tool input is listed for Claude Opus 4.5 and Claude Opus 4.1 and for no other model.

Another step depends on both. An agent that uses context editing should be checked to confirm that it saves tool results. This applies when it comes from Claude Opus 5.5, 5, 4.8, 4.7, 4.6, 4.5 or 4.1, or from Claude Sonnet 5.5 or 5. It is not listed for Claude Sonnet 5.6.

Consider two agents that both use context editing and send handoff notes after tool results. The one on Claude Opus 4.5 adds the introductory line, confirms that tool results are saved, and checks how it reads tool input. The one on Claude Sonnet 5.6 has only the introductory line among those three steps.